No report builder in the checkout, yet a colleague needs to view the results of an eval committed through `/claude-api build-eval`? The HTML report can be rebuilt without anything extra in the repo. First the colleague invokes a `/claude-api` command, and any of them will do, because each extracts the lite builder along with the claude-api skill's guides. Then `node` runs the extracted script on the eval's directory:

```bash
node "<base directory>/shared/evals/report/build-report-lite.mjs" .claude/hillclimb/<flow>/
```

The skill's base directory, displayed at load time, fills the first placeholder. The output is `report.html`, and the script that makes it is `build-report-lite.mjs`.